**Organization admin features in the Anthropic Go SDK: RBAC names, telemetry and sign-out**

*I wrote our admin tooling in Go a while ago and it reads `name` on RBAC roles. Is that still the right field, and what else has been added for admins since?*

Switch to `display_name`. Version 1.79.0 of the Anthropic Go SDK (2026-10-07) added it to RBAC (role-based access control) roles and deprecated `name`.

Several admin features followed. Telemetry destinations joined the Admin API in 1.81.0 (2026-10-14), together with a telemetry destination test endpoint. Workspace rate-limit updates came to the Admin API in 1.83.0 (2026-10-20). Version 2.5.0 (2026-11-02) delivered generally available methods for analytics, spend limits and RBAC, and 2.7.0 (2026-11-05) added support for signing organization members out everywhere.